Five questions and a recommendation make up one onboarding interview in anthropics/claude-for-legal, which by its own account is short, unlike the other cold-starts. It serves a plugin that it describes as "the app store", and it casts its own job as that of an onboarding recommendation engine: find out what the user does, suggest a starter pack, install the chosen skills. The plugin is legal-builder-hub and the skill is its `cold-start-interview`.